About 750k words or about 555k words: both are valid estimates of what 1M tokens holds, and the right one depends on the Claude model. The larger number describes models earlier than Claude Opus 4.7. The smaller number, which also equates to roughly 2.5M Unicode characters, describes the tokenizer that arrived with Claude Opus 4.7 and is now the current one. A developer who reuses the older estimate on the current tokenizer will overestimate how much text fits.